**The `claude update` command**

`claude update` applies a Claude Code update right away instead of waiting for the next background check.

```bash
claude update
```

Its output tells you what happened. After an update installs, it prints a line ending in `to version <new version>`. When you already have the newest version, it prints `Claude Code is up to date (<version>)`. Installations managed by Homebrew, WinGet or apk show a different message, `Claude is up to date!`.